**Keeping a plugin's slash command name clear and unique**

An author who wants a Claude Code plugin command to be unique can think about putting the plugin's name at the front of it, and should steer away from names that common commands already use. Clarity comes from choosing a name that describes an action and from joining its words with hyphens when there are several. These four pieces of advice make up the "Command Naming Conventions" of the command-development skill's plugin-features reference, part of the plugin-dev plugin in anthropics/claude-plugins-official.